The header lines of a floor layout section in Anthropic's claude-for-manufacturing plugin number seven, and the floor layout contract marks all of them Required: `Layout version`, `Contract version`, `Drawing`, `Aspect`, `Read`, `Zones` and `Confirmed by`. They sit above the table of machine rows as a bulleted list. Three of them, as written in the contract's Fairview example:

```
- **Layout version:** 1
- **Contract version:** 2
- **Aspect:** 1.60
```